`quora-ads-campaign-plan` belongs to Quora Ads Optimizer, the Claude marketplace plugin from Automations.app. The skill plans four parts of a Quora Ads campaign: its objectives, its ad-set structure, its budgets and its measurement. It is limited to planning and does this work without creating anything.